**Anything I should do before rolling out `forceLoginOrgUUID` for Claude Code? Some of our devs have their own API keys, and a few machines already use `allowedAdminConsoleOrgUUIDs`.**

Both details affect your rollout. Ask developers to remove their Anthropic API keys first. Once the managed setting `forceLoginOrgUUID` is on a computer, making it follow your Enterprise Admin Console and refuse other organizations, Claude Code won't start a session that has an Anthropic API key. For the machines that use `allowedAdminConsoleOrgUUIDs`, don't swap it out. Keep that setting in place of `forceLoginOrgUUID` on those computers, and deploy `forceLoginOrgUUID` on the rest.